Three situations narrow what an advisor is offered at the end of a portfolio review. Without the advisor's agreement to save a portfolio, the platform analytics and everything that reads them drop out of the offer. With the analytics platform unconnected, so that Step 2b never ran, the analytics are presented as something that could be run. On an analysis-only pass there is no draft plan or memo to explore further. All three follow from one rule in the portfolio-rebalance-review skill of Anthropic's Claude for Financial Advisors plugin: offer only directions this run can actually deliver.